A 400 error greets the maintainer of a code review bot after he asks Claude, through the OpenAI Python SDK, for a different thinking mode:

```python
extra_body={"thinking": {"type": "adaptive"}}
```

The OpenAI SDK compatibility layer, Anthropic's way of reaching the Claude API from an OpenAI client, rejects that value: `{"type": "adaptive"}` returns a 400 error. On Claude 5 and later models and Claude Mythos Preview, he should drop the `thinking` field, since thinking is on by default. On other models he sends this form:

```python
extra_body={"thinking": {"type": "enabled", "budget_tokens": 2000}}
```

Some models reject `enabled` in the native Claude API. For those, the layer converts `enabled` into adaptive thinking. The `budget_tokens` key still has to be present on those models, yet its value has no effect.